**`/preferences.md` in the memory store listing**

`/preferences.md` is the path that the memory store API listing showed in the Claude Cookbook Managed Agents example of April 24, 2026. The agent had written that file to `/mnt/memory/shopper-preferences/preferences.md` in its environment, but the listing left off the mount prefix. A memory store is a public beta Claude Managed Agents container for text files. The listing came from this Anthropic Python SDK call:

```python
page = client.beta.memory_stores.memories.list(store.id, view="full")
```